**There are about 90 hosts I'd like to block for `web_fetch` in Claude Managed Agents. Will they fit?**

Not in one list. Each `allowed_domains` or `blocked_domains` list on a Managed Agents web tool holds 1 to 64 domains, and each domain is 1 to 255 characters long. Limit violations get a 400 `invalid_request_error`.

You may be able to shrink the list, because a listed domain also matches its subdomains: `example.com` replaces separate entries for `docs.example.com` and `api.example.com`, provided you want to block all of it.

Remove repeats too, since a domain can appear only once in a list. `www.example.com` and `example.com` count as different domains, so listing both is not a duplicate. Managed Agents uses the beta header `managed-agents-2026-04-01`.